Mechanics ask a car-repair assistant questions with whole manual chapters attached. Its developer adds a step that measures each prompt first, then updates the project README, which lists every Claude API endpoint in use next to its data handling status.

The new step is token counting, served by `/v1/messages/count_tokens`. Its HIPAA status is Eligible, which means a workload that needs HIPAA readiness can use it. Zero data retention is a separate entry: also Eligible, but with restrictions that apply to Covered Models.

With the Python SDK, the call takes a model and messages, just as creating a message does:

```python
import anthropic

client = anthropic.Anthropic()

response = client.messages.count_tokens(
    model="claude-opus-5-6",
    messages=[{"role": "user", "content": "How do I bleed the brakes on this model?"}],
)

print(response.json())
```

The response holds `input_tokens`, an estimate that can differ slightly from the number used when the message is created.